**Sandbox-per-session pattern: the one memory condition on the image**

The sandbox-per-session pattern gives every self-hosted Claude Managed Agents session (beta) a sandbox of its own. For memory stores, it places a single condition on the sandbox image: `/mnt/memory` has to be present and writable. The worker downloads stores there and syncs the agent's changes back. Bind-mounting the memory directories to the host is unnecessary, as the store, not the sandbox, keeps the lasting copy of every memory.